**Device profiles for a Zoom Room: which endpoints?**

Six operations, all under `/rooms/{roomId}/device_profiles` in the Zoom Rooms API (base URL `https://api.zoom.us/v2`). The Zoom plugin for Claude lists them with these operation IDs:

```
GET    /rooms/{roomId}/device_profiles                     # getRoomProfiles
POST   /rooms/{roomId}/device_profiles                     # createRoomDeviceProfile
GET    /rooms/{roomId}/device_profiles/devices             # getRoomDevices
GET    /rooms/{roomId}/device_profiles/{deviceProfileId}   # getRoomProfile
PATCH  /rooms/{roomId}/device_profiles/{deviceProfileId}   # updateDeviceProfile
DELETE /rooms/{roomId}/device_profiles/{deviceProfileId}   # deleteRoomProfile
```

The first lists a room's device profiles and the second creates one. The `/devices` path gets device information. The last three read, update and delete a single profile by its `deviceProfileId`. Despite their names, `getRoomProfile` and `deleteRoomProfile` act on a device profile; the room's own profile is read with `getZRProfile` at `GET /rooms/{roomId}`.